`/claude-api` is typed ahead of a plain-language request to get Claude's help with Claude Sonnet 5.6. Four suggested prompts cover migrating, checking for breakage, updating prompts, and starting fresh, in that order:

```text
/claude-api migrate this project to claude-sonnet-5-6
```

```text
/claude-api list what breaks moving to claude-sonnet-5-6. Don’t edit code.
```

```text
/claude-api update this project’s prompts for claude-sonnet-5-6. Only fix behavior that I confirm.
```

```text
/claude-api build a small app that uses claude-sonnet-5-6
```

The second asks for a report with no code edits, and the third limits fixes to behavior that the developer confirms.